Registration fees, a claimed phone number, a disconnected WhatsApp channel and released numbers are possible side effects of managing an organization's Sender Profiles through Claude. The first two can follow from creating a profile, and the last two can follow from deleting one. These warnings come from the Claude marketplace listing for the Sent connector, a messaging connector for SMS, WhatsApp and RCS.